**My systemd service for `claude remote-control` dies right away with "Enable Remote Control?" got no answer. What now?**

On its first run, Claude Code's `claude remote-control` command asks "Enable Remote Control?". In a script or a service, standard input ends before anyone can reply, so you get this:

```text
Remote Control did not start: "Enable Remote Control?" got no answer. Run `claude remote-control` at a terminal and answer y once; it won't ask again.
```

Open a terminal as the same user that your script or service runs as, run `claude remote-control` once, and answer `y`. Make sure it is that user account and not a different one you normally log in with. After that single confirmation, Claude Code won't ask the question again, and your service can get past it.